**"It only knows about their machine manuals"**

Factories that subscribe to a maintenance service load their own equipment manuals, and technicians then type questions and read whatever Claude replies. The service's founder argues that a tool confined to one company's paperwork can't be open-ended.

Claude Platform decides whether an offering is promptable or non-promptable by what end customers can do, and narrow scope is not enough. A domain or company-data assistant is promptable if end customers can ask in their own words and get Claude's answers as written, even when it covers one field or only their company's documents. This service fits that description. The non-promptable classification applies only when three conditions all hold: the assistant answers solely from sources the developer controls, it checks each reply against those sources, and it declines everything else. An assistant that meets only one or two of them does not qualify.